**What exactly goes in the agent update when dropping `speed`?**

*Claude Managed Agents, Claude Opus 4.8, `speed: "fast"` set. We're staying on the model. Is one small update the whole job?*

It takes an update plus a follow-up step. Fast mode was removed for Claude Opus 4.8 on November 30, 2026, and each agent that set `speed: "fast"` on that model needed updating.

In the update, send a `model` object that leaves `speed` out and repeats every setting you want to keep. Do this for each affected agent.

The update creates a new agent version. Using that version requires the same changes you would make when a model is retired, which the Managed Agents guidance "When a model is retired" describes, so include those changes in your rollout.